Imagine a Claude API response with two `tool_use` blocks, one requesting record MUG-7 and one requesting MUG-9. The program collects both outputs into one list and returns that list as a single message with the role `"user"`. Claude still has to know which output belongs to which request, so each `tool_result` block repeats the `id` of its call. In Python that identifier is `block.id`, and it goes into `tool_use_id`:

```python
{
    "type": "tool_result",
    "tool_use_id": block.id,
    "content": "stock: 140, weekly sales: 45, supplier: SUP-2",
}
```